To return to a previous conversation in Claude Code, you can identify it by ID, identify it by name, or browse a session picker. In that picker, the label `bg` tells you which entries are background sessions (ones detached from the terminal). All three routes go through one command, `/resume`, whose optional `[session]` argument holds the ID or name. Typing `/continue` reaches the identical command, since it is an alias.